Using one email address for both a personal Claude account and an organization is the condition for bringing personal work along when joining that organization. With matching addresses, much of the work can go straight into the shared workspace and no data export is involved, although some of it stays behind. This option is the move of a personal Claude account to a Team or Enterprise organization.